The mcp-builder skill's MCP Server Evaluation Guide, in Anthropic's anthropics/skills repository, attaches a warning to the step where an MCP server's content is explored with read-only tool calls: some tools may return lots of data, which would cause the explorer to run out of context. It prescribes incremental, small and targeted tool calls, use of the `limit` parameter in all tool call requests to limit results (<10), and pagination.